**Q: Drafting the handoff message to whoever runs our self-hosted Claude Managed Agents deployment. Issuer URL, and what else?**

As administrator of the authorization server that accepts workload authorization grants (the JWTs that the deployment trades for access tokens), send the operator four things: your exact issuer URL, your token endpoint, your scope names, and the client ID if you registered a client.

Add one statement that is easy to forget. Say whether any service on those ports, or on the MCP server's ports, trusts the deployment's network. An admin API is an example of such a service. This handoff is also required when your server is Keycloak.